**What exactly is Cowork, and does it check my tools one after another?**

Cowork is a workspace in Claude that reaches your information in two ways. It links to your tools through connectors, which are integrations with services such as Slack and Notion, and it reads browser tabs through Claude in Chrome. Once you add your messaging, task and dashboard sources, Cowork queries them in parallel instead of working through them one by one. A single request can therefore draw on a Slack workspace, a Notion task list and a web dashboard at once.